**Q: I wrote a custom subagent in Claude Code and described it as "security expert," but it rarely gets picked. What should I change?**

Rewrite the description field so it says when the subagent should be used. A custom subagent is a reusable specialist defined in a markdown file in `.claude/agents/` or `~/.claude/agents/`, and Claude Code relies on its description field to decide when to delegate work to it. Anthropic's April 7, 2026 guide "How and when to use subagents in Claude Code" advises being specific about the trigger conditions and going beyond the bare capability. Its comparison matches this case exactly: "Reviews code for security issues before commits" routes better than "security expert." The first version names both the job and the moment that calls for it.